When a work or school account lets Claude read Microsoft 365 data, credential handling is split between components. Encryption and management of the credentials belong to Anthropic's backend infrastructure. Exchanging tokens on a user's behalf (the On-Behalf-Of exchange) and caching them separately for each user, so that the Graph API can be called, is handled by Microsoft's Azure SDK. The MCP server holds no role in storing or managing the credentials. This arrangement is how Claude's Microsoft 365 connector treats credentials.